A landscaping company's engineer wants one paste-and-run test showing that the software linking claude.ai to the job-quote MCP server came from Anthropic's release workflow.

For a Claude Enterprise MCP tunnel release, cosign 3 or later checks each artifact twice. `cosign verify` covers the signature, and `cosign verify-attestation --type slsaprovenance1` covers the provenance. Both use the same issuer and identity pattern. The digests come from the MCP tunnel releases page, which also gives a new identity pattern if the signing identity changes.

```bash
(
  set -- \
    --certificate-identity-regexp '^https://github\.com/anthropics/(mcp-gateway|tunnel)/\.github/workflows/publish\.yml@refs/heads/main$' \
    --certificate-oidc-issuer https://token.actions.githubusercontent.com
  for REF in \
    us-docker.pkg.dev/anthropic-public-registry/charts/tunnel@<chart-digest> \
    us-docker.pkg.dev/anthropic-public-registry/images/tunnel-gateway@<gateway-digest> \
    us-docker.pkg.dev/anthropic-public-registry/images/tunnel-client@<client-digest>
  do
    cosign verify "$@" "$REF" > /dev/null &&
      cosign verify-attestation --type slsaprovenance1 "$@" "$REF" > /dev/null &&
      echo "Verified $REF" || exit 1
  done
)
```

Run in bash or zsh, the script prints one `Verified` line per artifact and exits at the first failure. Three lines mean the engineer deploys by these digests. With fewer, the release must not be deployed.